To find, group, target or count subscribers on beehiiv, a publisher can describe the intended audience in ordinary words. That description is converted into a beehiiv subscriber segment, and the number of readers who match it is reported back. The item that handles both steps is build-segment, one of six listed under "What's included" for the Beehiiv plugin in the Claude marketplace.